# Worked example: a colored budget figure in the Claude Desktop status line

This example builds a status line for Claude Desktop on third-party (3P) on macOS or Linux. The status line is the text above the message box that comes from a program you install. The goal is "82% of $500 used this month", with the percentage in yellow.

A file holds two numbers, the amount used and the budget. This shell script, saved as `status-line`, reads them:

```sh
#!/bin/sh
read -r used total < /opt/example/budget.txt
pct=$((used * 100 / total))
printf '\033[33m%s%%\033[0m of $%s used this month\n' "$pct" "$total"
```

The file path is absolute because the script's working directory is `/`. Any extra tool should be called by full path too, as `PATH` contains only `/usr/bin:/bin:/usr/sbin:/sbin`.

Text starts out gray. ANSI codes `31` to `36` give red, green, yellow, blue, magenta, and cyan, and `91` to `96` give the same six. The script uses `33` for yellow and `0` to return to gray, where `39` would also work. Other colors come out gray, and a code such as bold changes nothing.

Install it on a test device under root ownership:

```bash
sudo mkdir -p /opt/example/bin
sudo cp status-line /opt/example/bin/status-line
echo "410 500" | sudo tee /opt/example/budget.txt
sudo chown -R 0:0 /opt/example
sudo chmod 755 /opt/example /opt/example/bin /opt/example/bin/status-line
sudo chmod 644 /opt/example/budget.txt
```

With 410 of 500 used, the script prints 82%. Once `sessionStatusLine` points at the script, Claude Desktop displays the first non-empty line of output, read as UTF-8 and limited to 200 characters. Markdown asterisks or a link in that line would show as plain text. A line too wide for the message box ends in "…" and appears in full on hover.